A cinema chain has one Claude organization per country, all under a single parent organization. A developer writing an administration script creates a new Admin API key in the Claude Console and finds that it reaches only one country's organization.

Where the key was created determines its scope. After Centralized Management left beta on December 8, 2026, new Admin API keys from claude.ai and from the Claude Console covered one organization. Keys created at admin.claude.com work across all organizations of the parent, under two conditions: the parent organization is enrolled in Centralized Management, and it includes a Claude Enterprise organization.

If the chain meets both conditions, the developer creates the script's key at admin.claude.com and uses it for every country. The release did not narrow older credentials, because existing keys kept their access.